**Glossary for debugging MCP tunnels on Claude Platform**

These terms come up when diagnosing an MCP tunnel, a research preview feature of Claude Platform. Each entry gives the rule attached to the term.

**Tunnel edge.** The endpoint that the cloudflared component of your stack connects out to. The connection uses outbound TCP/UDP on port 7844, and a firewall that blocks this port commonly keeps a tunnel from connecting.

**Inner TLS.** The TLS session from Anthropic to your proxy. If it fails on a certificate, confirm that the server certificate is within its validity period, that its Subject Alternative Name matches `*.<tunnel-domain>`, and that the CA that signed it is registered with Anthropic for this particular tunnel.

**Upstream MCP server.** The server your proxy routes requests to. The proxy-to-upstream connection supports IPv4 only. The egress range listed in the tunnel's network requirements describes cloudflared's path to the edge, which is a different hop.

**RFC1918 ranges.** The private IPv4 blocks `10.0.0.0/8`, `172.16.0.0/12` and `192.168.0.0/16`. With default settings, these are the only addresses the proxy dials.

**IP validation.** The proxy's check of a resolved upstream address, which exists to protect against server-side request forgery (SSRF). A hostname that resolves outside the permitted set yields the log line `IP validation failed: <ip> is not a private address`.

**`0.0.0.0/0`.** A CIDR that, when placed in the proxy's `upstream.allowed_ips` list, disables SSRF protection entirely. Avoid it anywhere other than local testing. A legitimate upstream address should be admitted through the narrowest CIDR that covers it.